**Ticket thread: "Warehouse assistant shows its reasoning to floor staff"**

**Reported by Tomás (operations).** Between lookups, the handheld screens fill with paragraphs such as "the count is lower than expected, so I should check the other aisle." Staff want one short line that says what the assistant is doing.

**Reply from Ingrid (backend).** Those paragraphs come from interleaved thinking, the reasoning that Claude does after a tool returns and before its next call or its answer. Our agent runs Claude Opus 5.6 on the Messages API through the Python SDK, and I set this while debugging:

```python
thinking={"type": "adaptive", "display": "summarized"}
```

With `display` at `"summarized"`, the thinking blocks in each response of the tool loop are readable, and a response to a tool result can begin with one. Our front end renders them.

**Tomás.** Can we delete those blocks as soon as they arrive?

**Ingrid.** From the screen, yes. From the conversation history, no. Every response returns to the API whole, thinking blocks and all, as the assistant message ahead of the next `tool_result`. The filter belongs in the rendering code.

**Comment from Wen (product).** A status line between calls with no reasoning on screen is the case that progress updates are meant for. Let's adopt those for the handhelds and keep summarized thinking for the internal debug view.

**Ingrid.** Agreed. One related item for the ticket: a stock reconciliation makes many tool calls, and Claude Opus 5.6 can think after any of the results. Our output limits and cost estimate have to account for that. Each round of thinking is billed as output and then as input for the rest of the turn, and `max_tokens` covers one request, not the full loop.

**Resolution.** Progress updates for staff, history left intact, estimate revised.